**What decides whether Claude Managed Agents accepts a budget value in a session update? Writing validation for our Go admin tool.**

The first test is whether the session has a budget right now. Claude Managed Agents (beta) accepts a non-null `budget`, written `Budget` in Go and C#, only on a session that currently has one. Two kinds of session fail that test: those created without a budget, and those whose budget was removed earlier. Neither can receive a budget through an update, so disable the control for them. For sessions that pass, also check the amount: the new cap (`MaxListCost` in Go, in cents, so "500" is $5) must be strictly greater than the session's consumed list cost.